# Audit checklist: inherited instructions when moving an agent to Claude Fable 5.2

An agent that ran on Claude Fable 5.1 carries text from its history: system prompts, skills, agent files, and memory. Two kinds of leftover text deserve attention on Claude Fable 5.2.

**Text that pushes delegation**

- [ ] Find every line in the system prompt, skills, or agent files that tells the model to hand work to subagents, the helpers it starts through a tool. Review these lines before touching the tool description.
- [ ] Note the effort level, the setting that governs how much the model thinks and how many tool calls it makes. At higher levels such as `xhigh` and `max`, Anthropic saw Claude Fable 5.2 review its own work through subagents in an agentic coding product. Claude Fable 5.1 showed no such behavior on those tasks.
- [ ] Change the subagent tool description only when the model starts more subagents than the tasks need. The change is most useful where the setup already invites delegation and subagents consume a large share of tokens. A plain description with nothing else asking for delegation can likely stay.

**Text that pushes caution**

- [ ] Read memory, notes, and instruction files for cautious rules that built up over past sessions. Claude Fable 5.2 follows them closely and may request approvals it doesn't need. Anthropic saw this mostly in setups where several agents worked together.
- [ ] Remove the outdated rules from the agent's context.
- [ ] Search for the word "never", which Claude Fable 5.2 takes as absolute. Replace "never delete files" with "ask for approval before deleting files" if the model should remain responsible for deletion.
- [ ] Keep your own confirmation step for risky or irreversible actions.

Make these edits in new conversations only, since a resumed conversation with changed `system` or `tools` can return a 400 error.